**Fixing a key exchange mismatch between Claude Desktop and an SSH server**

When Claude Desktop's error details read `SSH key exchange` or `no matching key exchange`, the server needs another key exchange method; if the text says `jump host`, the jump host needs it. Leave one login open until a second succeeds, to avoid a lockout. DSA key users should add an ECDSA key beforehand. Bring OpenSSH up to date, then look through `sshd_config` and `/etc/ssh/sshd_config.d/` for `KexAlgorithms` lines. Skip any list that begins with a hyphen, and put `ecdh-sha2-nistp521` in the others. Validate any edit before reloading `sshd`:

```bash
sudo sshd -t
```

Finally, quit and reopen Desktop.